A developer of a real-estate listing analyzer has sketched a dispatcher: a queue, a pool of workers, and code to decide which listings go to which model call. He would rather not maintain any of it.

With a multiagent session in Claude Managed Agents (beta), there is no orchestration code to write. The coordinator, which is the agent that hands work to other agents, is given delegation tools automatically and decides when to use them. His part is to declare a `multiagent` block on the agent, listing whom it may delegate to.

The client side keeps its familiar shape: it creates one session and reads one stream. In the Python SDK, with `agent` as the coordinator and `env` as an existing environment:

```python
session = client.beta.sessions.create(
    agent=agent.id, environment_id=env.id, async_tools={"type": "enabled"},
    budget={"type": "limit", "max_list_cost": {"amount": "2500", "currency": "USD"}},
)
```

The budget amount is in cents, so `"2500"` caps the session at $25.00.